A DevOps engineer named Hana is porting a shell script that retitles agent sessions for a travel agency. She changed the hostname to the AWS one but kept the line `Authorization: Bearer $ANTHROPIC_API_KEY`, and now she is unsure which credentials belong in the call.

The curl example for Managed Agents Update Session (beta) on Claude Platform on AWS has no Anthropic API key Bearer header. It authenticates with AWS SigV4, which signs the request using AWS credentials. Two curl options take the place of her Bearer line:

```bash
--aws-sigv4 "aws:amz:$AWS_REGION:aws-external-anthropic" \
--user "$AWS_ACCESS_KEY_ID:$AWS_SECRET_ACCESS_KEY"
```

The first option turns on signing and names the region and service. The second supplies the access key ID and the secret access key, joined by a colon. The same example also sends the AWS session token with `-H "x-amz-security-token: $AWS_SESSION_TOKEN"`.